Kai, a cybersecurity startup that uses Claude as the analysis layer of its autonomous defense platform, investigated and triaged 250 million vulnerabilities in 20 hours, according to its case study on claude.com. Enterprise scanners had surfaced those vulnerabilities. Kai eliminated 83% of them as benign and triggered auto-remediation for the findings that were exploitable.